A bid writer at a leisure operator has a council contract up for renewal and too few days to prepare the proposal. He also has a broken email layout waiting on an outside coder. He asks whether any similar organization has eased both problems.

YMCA South Australia reported doing so with Claude. Tender submissions are the proposals it writes to win and retain government contracts, and its case study cites 20–30% time savings on tender content creation, with measurable improvements in submission quality. The submissions now reflect a depth of research, financial modeling and stakeholder alignment that would be difficult to achieve manually in the available timeframes. Work that once required contracted developers, including HTML/CSS development, email template coding and integration troubleshooting, is now handled internally.